Someone who removed the old desktop program, or who can't sign in to it, may assume they must reinstall it to rescue their projects. They don't need to, and they couldn't: no download of the standalone Claude Science app is offered now, whether for a reinstall or a second machine. Saved work is added to Claude through claude.ai/move-claude-science without the app. Two limits apply: Team and Enterprise members may need admin permission, and March 31, 2027 is the cutoff for organizations with HIPAA compliance enabled.